**When did inference hooks leave beta, and for which kind of Claude organization?**

Anthropic took inference hooks out of beta on October 20, 2026, and the announcement named Claude Enterprise organizations. If your company has a Claude Enterprise organization, any tutorial or comparison chart that still labels inference hooks as a beta feature reflects their status before that date.

Keep the organization type attached to the fact. The change was stated for Claude Enterprise only, so it shouldn't be read as a statement about Claude Console organizations, which are the other kind of organization and are also called Claude Platform organizations.